**Transferring shared space ownership in Zoom Team Chat**

When a shared space needs a new owner, the Zoom Team Chat API handles the handover with one PATCH request, relative to the base URL `https://api.zoom.us/v2`:

```
PATCH /chat/spaces/{spaceId}/owner
```

This path is separate from the `/admins` and `/members` paths of a space, and PATCH is the only method that the Zoom plugin's Team Chat reference shows for it. The operation goes by the ID `transferSpaceOwner`.